Labels like 2400000 crowd the bars on a fundraising manager's donation chart, and he wants something shorter. The data-visualization skill in Anthropic's Data Analyst plugin (anthropics/knowledge-work-plugins) supplies a helper, `format_number(val, format_type='number')`, that abbreviates chart labels to one decimal. It uses B when the absolute value is at least 1e9, M at 1e6 and K at 1e3, and it prints smaller values as whole numbers. The `'currency'` type follows the same steps with a `$` prefix:

```python
if format_type == 'currency':
    if abs(val) >= 1e9:
        return f'${val/1e9:.1f}B'
    elif abs(val) >= 1e6:
        return f'${val/1e6:.1f}M'
    elif abs(val) >= 1e3:
        return f'${val/1e3:.1f}K'
    else:
        return f'${val:,.0f}'
```

His 2400000 therefore becomes `$2.4M` as currency, or `2.4M` with the default `'number'` type. The `'percent'` type returns `f'{val:.1f}%'`, and any type other than these three returns `str(val)`.